A horoscope widget written in PHP should swap in a stock response whenever the Claude API answers with a server error. Its developer put a try/catch inside the request hook, and it has never caught one of these failures.

The hook is a middleware in the Anthropic PHP SDK: code that receives the request and `$next`, the closure that runs the rest of the chain and sends it. `$next` returns a response for every HTTP status, including 4xx and 5xx. The SDK throws its typed exceptions, subclasses of `Anthropic\Core\Exceptions\APIException`, only after the entire middleware chain has returned. The middleware should therefore examine the response instead of waiting for an exception.

```php
use Psr\Http\Message\RequestInterface;
use Psr\Http\Message\ResponseInterface;

$fallback = function (RequestInterface $request, \Closure $next): ResponseInterface {
    $response = $next($request);
    // A 4xx or 5xx arrives here as an ordinary response.
    // Inspect it, then return it or a replacement.
    return $response;
};

$client = new Client(requestOptions: ['middleware' => [$fallback]]);
```